### One entry in `tools`, and then what?

**Asked:** A teammate's agent definition for Claude Managed Agents has a `tools` list containing nothing but the object below. Is that a placeholder, or does the agent actually get something from it?

```json
{ "type": "agent_toolset_20260401" }
```

**Answered:** It's a complete, working entry. That type is the built-in agent toolset of Claude Managed Agents (beta), and including it when the agent is created enables every tool in the set by default. There are eight: `bash`, `read`, `write`, `edit`, `glob`, `grep`, `web_fetch` and `web_search`. None of them has to be switched on individually.

The platform matters, though. If your teammate deploys on Amazon Bedrock, the web fetch and web search tools are not available there.